At a school district, an automation opens a desktop timetable program, looks at the screen, and types room changes into it. It was written for Claude Haiku 4.5 and runs through Google Cloud. The developer plans to move it to Claude Haiku 5.5 and expects to change only the model name.

That swap alone is not enough. The capability in use here is computer use, where the model operates a computer's interface. On the Claude API and on Google Cloud, computer use with Claude Haiku 5.5 needs the `computer_toolset_20260801` toolset. This is a breaking change for code written for Claude Haiku 4.5, so the existing computer-use setup has to change along with the model.

The developer updates the request to use `computer_toolset_20260801` in the same release that changes the model. The same step would be needed if the district called the Claude API directly.